**I heard Claude on Google Cloud is base64-only for images, full stop. True?**

That's true for just one of the two offerings. Claude Models on Google Cloud (Google managed) accepts only base64 image sources. It provides vision through the Messages API and has a lower request size limit than the Claude API's.

Claude Models on Google Cloud (Anthropic managed) has no base64-only restriction, and it supports vision in both the Messages API and Claude Managed Agents. All Claude models accept images on either offering, so the choice turns on source types and APIs. If you want to reference images by URL, go with the Anthropic-managed one, and confirm that your organization's **Allow images and PDFs by URL** setting, which is on by default, hasn't been turned off.